**Design note: three layers of conditions on the EFS transcripts role**

Access to transcripts in an Enterprise Frontier Safeguards (EFS) customer-held Amazon S3 bucket depends on three sets of conditions in the CloudFormation template: one for becoming the role, one for acting in S3, and one for using the KMS key.

**Layer 1: assuming the role.** The caller has to be a pathless role in AWS account `804820989669` whose name matches `anthropic-storage-broker-*`, and `aws:PrincipalOrgID` has to be Anthropic's AWS organization. The external ID is `anthropic-efs:${OrganizationId}:${UserProfileId}` when a user profile ID is set and `anthropic-efs:${OrganizationId}` when it is not. The source identity, which names the session's job, must be on the role's list. The review role follows the same pattern with `anthropic-review-broker-*`.

**Layer 2: acting in S3.** The source identity selects the grants.

- A session named `anthropic-efs-transcripts` may call `s3:PutObject` on `transcripts/*` under `TranscriptsWritesNamingTheKey`. The request has to set `s3:x-amz-server-side-encryption` to `aws:kms`, give the full ARN of the stack's key, and carry `If-None-Match`. Every transcript therefore ends up encrypted under that key, and a write to a taken name is refused by S3.
- A session named `anthropic-efs-transcripts-removal` may list versions under `transcripts/*` and call `s3:DeleteObjectVersion` there. A Deny in layer 1 reserves this identity for `arn:aws:iam::804820989669:role/anthropic-storage-broker-transcripts`.

**Layer 3: using the key.**

```yaml
- Sid: EncryptAndDecryptThroughS3
  Effect: Allow
  Action: ["kms:GenerateDataKey", "kms:Decrypt"]
  Resource: {"Fn::GetAtt": [RetentionKey, Arn]}
  Condition:
    StringEquals:
      kms:ViaService: {"Fn::Sub": "s3.${AWS::Region}.${AWS::URLSuffix}"}
```

The condition limits both actions to calls made via S3 in the stack's region. The verify and review roles carry the same statement. Among the three, the verify role alone also has `kms:DescribeKey`, through `DescribeBucketKey`.